**Q: Can I pass `--server-card` together with `--config ./mcp.json --server myserver`, so I get the card's headers plus my saved settings?**

The MCP Inspector CLI doesn't allow that combination. A Server Card is a JSON document describing a remote MCP server, and with `--server-card <url>` the card's remote takes the place of `--server-url` and the positional target. The flag therefore can't be combined with either of those, nor with `--server`, `--config` or `--catalog`.

It also can't be used with a method that makes no connection, meaning `servers/*` and `server-card/check`. To check how a card is hosted, give the card URL as the target instead:

```bash
mcp-inspector --cli --method server-card/check https://example.com/mcp/server-card
```

For a run that connects, choose one way to name the server: the card or the file.